Splitting the prompt set is a setup step in the claude-api skill's eval hill-climbing workflow, and it keeps the analyzer from overfitting to the reported number. The analyzer reads transcripts between rounds to propose changes to the Claude app, so by design it fixes the specific cases it sees. The reported score must come from cases it never read. In the default split, train is the set whose transcripts the analyzer reads, and test is scored every round without being opened by the analyzer.